A brand manager used to exhaustive creative briefs expects the plan for an art print to fix every shape and position in advance. He asks why Claude's instructions call for something shorter.

The reason appears in the canvas-design skill in Anthropic's anthropics/skills repository, under the guideline "Leave creative space". The skill splits the work in two: a design philosophy, meaning a written aesthetic movement, comes first, and then what the skill calls "the next Claude" receives it and expresses it visually. The guideline tells Claude to remain specific about the aesthetic direction while staying concise enough that the next Claude has room to make interpretive choices. Those choices are expected to be made at an extremely high level of craftsmanship too. A plan that decided everything would leave nothing to interpret, so the philosophy sets a clear direction and stops short of dictating each detail.